**What gets recorded if Claude hits a site on the safety list?**

*Curious what Anthropic keeps when a site checked by Claude in Chrome, or by the built-in browser in Claude Desktop on third-party (3P), is actually a match. Is that record tied to my company?*

For a checked site that appears on Anthropic's site safety list, Anthropic makes an additional record with four items: the site's host name, its category on the list, whether the check was sent as a signed-in user, and the time. No account ID, organization ID, or IP address is part of that record. It comes on top of the basic safety check logs, which do include the IP address but contain no URL, page content, or prompt content.